Before writing any code for a restaurant-menu checker, a TypeScript developer estimates the work: Claude Opus 5.6 will visit each restaurant's site, and the plan budgets a week for custom code that answers every action Claude requests.

Browser use on the Claude API, where Claude drives a browser that the application runs, can be implemented in two ways. In Python and TypeScript, the starting point is the SDK's browser toolset class (beta), which the tool runner (also beta) can drive. This developer should begin there.

The other way is handling the calls by hand. The request declares `{"type": "browser_toolset_20260801"}` with no `name` and no beta header. The application then runs Claude's calls in order, returns one `tool_result` per call echoing `"toolset_name": "browser"`, and answers every call, or the next request is rejected. Browser use isn't available in Managed Agents.